Claude Mythos 5.2 accepts text and images as input and produces text as output. Its context window holds 1M tokens, and its max output is 128K tokens, a figure that is the limit for the synchronous Messages API. Two cutoffs describe what the model knows. The reliable knowledge cutoff, meaning the date through which its knowledge is most extensive and reliable, is June 2026. The training data cutoff is also June 2026. Access is restricted to verified organizations.